Will moving storage to `eu-central-1` also make Claude run inference there? It won't. Where model inference happens and where Anthropic processes your data are independent of this choice. What the choice does decide is where the cloud provider physically stores the bucket's objects. The setting in question is the region you pick for a customer-owned storage bucket, the bucket in your own cloud account that receives a workspace's Sealed Safety Data under the Enterprise Frontier Safeguards beta.